A graduate student named Wen is planning how to turn many transcripts into one set of notes. Her question is who should do the reading and who should clean up afterward.

The memory_distill `work_request.md` prompt in Anthropic's claude-cookbooks repository, an example for Claude Managed Agents, splits those jobs between two predefined agents. The analyzer has the narrow task: it reads one transcript and adds what it learned to memory. The organizer has the broad one: it tidies the whole memory, and it does so once the analyzers are done. Each analyzer therefore deals with a single file, while the organizer sees everything that was added.

The prompt states the split this way:

```
"{analyzer_name}" reads one transcript and adds what it learned to memory. "{organizer_name}" tidies the whole memory once the analyzers are done.
```

Wen fills the two placeholders with her agents' names.